The wait before a model produces the very first token of its reply is a specific part of overall latency, and it is an important measure when assessing model performance. Its name is time to first token, abbreviated TTFT. A reference answer in the Claude Cookbook's guide to retrieval augmented generation (RAG), dated July 2, 2024, described TTFT as a component of latency focused on that first token.